**For a denied custom tool call in Managed Agents, must my Python client send an error result?**

No. In Claude Managed Agents (beta), the server answers a denied call itself. This loop sends a result only for allowed or approved calls; `call_tool` and `approved_by_user` are your own functions:

```python
def send(payload):
    client.beta.sessions.events.send(session.id, events=[payload])

def send_result(event):
    send({
        "type": "user.custom_tool_result",
        "custom_tool_use_id": event.id,
        "content": [{"type": "text", "text": call_tool(event.name, event.input)}],
    })

with client.beta.sessions.events.stream(session.id) as stream:
    for event in stream:
        match event.type:
            case "agent.custom_tool_use":
                match event.evaluated_permission:
                    case "allow":
                        send_result(event)
                    case "ask":
                        approved = approved_by_user(event.name, event.input)
                        send({
                            "type": "user.tool_confirmation",
                            "tool_use_id": event.id,
                            "result": "allow" if approved else "deny",
                        })
                        if approved:
                            send_result(event)
            case "session.status_idle" if event.stop_reason.type != "requires_action":
                break
```

The loop has limits. It doesn't handle dropped streams or restarts, and it doesn't answer confirmations for built-in or MCP tools. If a call closes while someone is approving it, such as after an interrupt or another client's denial, it still runs the tool.